A film-club organizer streams short clips from his laptop to members through a small web app. He asks the volunteer who maintains it whether the picture quality of those clips can be set in code. The app is built on the Zoom Video SDK for Web.

The method for this is `updateSharedVideoQuality` on the media stream, the object returned by `client.getMediaStream()`. It updates the quality of shared video and takes a `VideoQuality` value. The screen-share guide in the partner-built Zoom plugin (anthropics/knowledge-work-plugins) gives this example:

```javascript
await stream.updateSharedVideoQuality(VideoQuality.Video_720P);
```

The call is awaited, so it goes inside an `async` function. The guide lists it under share quality optimization together with `enableOptimizeForSharedVideo(true)`, a separate call that optimizes a share for video content such as movies and animations.